How many times has each server-executed tool been invoked in total? In the Claude Managed Agents beta Sessions API, that cumulative per-tool count is held in `BetaManagedAgentsServerToolUsage`. A different question, how many tokens went into creating prompt-cache entries for each cache lifetime, is answered by a separate object called `BetaManagedAgentsCacheCreationUsage`.